A technical writer at an airline is preparing a one-page cheat sheet for the mobile team. She needs the short list of top-level calls that developers should recognize when working with Zoom Contact Center on iPhone, and she doesn't want to read the whole documentation tree first.

The partner-built Zoom plugin for Claude, in Anthropic's knowledge-work-plugins repository, is meant to route people to the right Zoom references without that reading. Its iOS reference map sorts the key methods of the Zoom Contact Center iOS SDK into three groups: interface, service lifecycle and video. The interface group has six entries:

- `sharedInstance`
- `chatService`
- `zvaService`
- `videoService`
- `scheduledCallbackService`
- `getCampaigns`

Four of them end in `Service`. She copies all six exactly, keeping the lowercase first letters, and points readers to the header `ZoomCCInterface.h` in the iOS SDK zip as a primary reference.